**`query()` compared with `send()` and `stream()` in the Claude Agent SDK**

`query()` is the V1 function of the Claude Agent SDK. It is an async generator of all messages, so TypeScript code reads the messages by looping over the call with `for await`. The V2 Session API, whose functions are named `unstable_v2_*`, is shaped differently. It divides the work between two calls on a session: `send()` passes in the message, and `stream()` is what the code iterates over.

```typescript
// V1
for await (msg of query({prompt}))

// V2
await session.send('Hello!');
for await (const msg of session.stream()) { /* ... */ }
```